**What happens to members who aren't in any of our ordered RBAC Groups? Do they just get no Claude Code managed settings?**

They receive the RBAC Group default. In Anthropic's beta organization API, when Claude Code managed settings are in `rbac_groups` mode, a member who belongs to no RBAC Group listed in `rbac_group_order` gets the default Claude Code managed settings. Two conditions define who this covers: the mode is `rbac_groups`, and none of the member's groups appears in `rbac_group_order`. The default has its own path in the API, `/v1/organizations/claude_code/managed_settings/rbac_group_default`, where a GET request retrieves it and a POST request sets, replaces or clears it.